Scrolling through a run of a moving company's quote agent, an engineer finds shell commands that nobody on the team wrote. She had assumed the team's packaged PDF guidance was pasted into the conversation behind the scenes, and she suspects a bug.

The commands are the normal mechanism of Agent Skills, here on `claude-opus-5`. A Skill is a directory in Claude's code execution environment, and once a request triggers it, Claude gets at the content through bash. The first command reads the main instruction file into the context window:

```bash
cat pdf-processing/SKILL.md
```

When those instructions point to another file, such as `FORMS.md` or a database schema, additional bash commands read it. When they mention an executable script, Claude runs it through bash and receives only the output. Her log therefore shows which parts of the Skill the quote needed, in the order they were used.